Audit and compliance data for a Claude organization comes from the Compliance API. A team that already reports on productivity or adoption through the Claude Code Analytics API or the Claude Enterprise Analytics API should treat audit data as a different integration. Access is set up for the Compliance API specifically, because the key types for audit and compliance data are its own.